Felipe, a sales enablement lead at a dental supply company, must write a short note to his finance chief explaining why the team should connect an AI assistant to its customer records. He wants to quote what is promised and mark it clearly as a promise.

The listing for the Zoho CRM connector in the Claude marketplace claims three benefits. Users can "spend less time on manual searching, data entry, and repetitive edits." They can "keep data accurate and consistent at scale." They can also set up and administer the CRM faster, "without switching between tools." These are the listing's own claims about connecting Claude to Zoho CRM, the cloud sales and customer platform. Felipe can present them in his note with that attribution.